**Q: I copied an example that sends `model="claude-opus-5-6"` to Claude in Microsoft Foundry. Is that string always right, or does it depend on my setup?**

It depends on what the deployment is called. In Microsoft Foundry, a deployment is the model instance that your API calls reach, and the `model` parameter carries the deployment's name. Foundry fills in the model ID as the default name, so an example that sends `claude-opus-5-6` fits any deployment of that model whose name was left alone. When someone typed a custom name at creation, send that name in place of the model ID. With the Python SDK, where `client` is an `AnthropicFoundry` instance:

```python
message = client.messages.create(
    model="my-claude-deployment",  # deployment name
    max_tokens=1024,
    messages=[{"role": "user", "content": "Summarize this ticket."}],
)
```